**Q: How does Colnodo use Claude?**

Colnodo, which helps bring internet access to rural communities in Colombia, described its use of Claude in a testimonial on Anthropic's Claude for Nonprofits page. It said it uses Claude to build a platform containing global information on Community-Centered Connectivity Initiatives, and to improve the monitoring of its projects. The organization added that Claude lets it "take on much more than we were previously able to," all while it carries on its rural connectivity work in Colombia.